A browser task that reaches a login screen doesn't have to stall, and your password and one-time code can stay out of Claude's view. In Claude in Chrome, Anthropic's extension for Google Chrome on paid plans, Claude can ask 1Password for the login, every request waits for your biometric approval, and 1Password itself enters the credential. This sign-in method uses 1Password for Claude, which is a beta available on macOS.